Marek's research group runs several Claude Code teammates side by side in tmux panes, and some members also use Remote Control. His lab's workstations must start every process through a script that injects credentials, and he assumes that the panes are left out because they are interactive.

They are covered, given a recent enough version. `CLAUDE_CODE_PROCESS_WRAPPER` names a corporate launcher that Claude Code runs in front of the processes it starts from its own binary. In Claude Code v2.1.210 or later, that includes the session processes that Remote Control starts and the split-pane teammate sessions that agent teams start in tmux or iTerm2. Teammate panes are interactive and not background processes, but Claude Code's binary starts them, so the launcher applies.

Marek should set the variable to the script's absolute path and confirm that each machine runs v2.1.210 or later. Windows machines ignore the variable.